**`user` messages as a second path for outside text**

A `user` message on the Claude API can carry outside text just as tool output can, for example a message that the application relays or a log that a user pastes. While an async tool call is running, Claude sometimes takes such text to be that call's result. This happens even in applications that send results only in `tool_result` blocks. Claude's reading of the text therefore shouldn't be relied on to hold back a risky step like a refund or deploy.